# Interview prep: explaining the Claude tool runner in three answers

**"What does a team gain by switching to it?"**

The tool runner is the Claude SDK feature, under the `beta` namespace, that replaces a hand-written tool loop. Anthropic's tutorial converts an agent with two tools, `create_calendar_event` and `list_calendar_events`, running on `claude-opus-5-6`. The printed answer is identical before and after. The gain is in maintenance: about half the lines, no manual loop, and schemas kept next to the implementations.

**"Show me what 'next to the implementation' means."**

In Python the definition and the logic share one function:

```python
@beta_tool
def create_calendar_event(title: str, start: str, end: str,
                          attendees: list[str] | None = None,
                          recurrence: dict | None = None) -> str:
    """Create a calendar event with attendees and optional recurrence.

    Args:
        title: Event title.
        start: Start time in ISO 8601 format.
        end: End time in ISO 8601 format.
        attendees: Email addresses to invite.
        recurrence: Dict with 'frequency' (daily, weekly, monthly) and 'count'.
    """
    if attendees and len(attendees) > 10:
        raise ValueError("Too many attendees (max 10)")
    return json.dumps({"event_id": "evt_123", "status": "created", "title": title})
```

Point out the three string parameters, the two that default to `None`, the single-line description followed by an `Args:` entry for every parameter, and the JSON string that reports the event ID, status and title. The decorator is imported with `from anthropic import beta_tool`.

**"Our backend isn't Python. Is it still an option?"**

Yes, though the method name follows each language's conventions:

- C#: `client.Beta.Messages.ToolRunner()`
- Go: `client.Beta.Messages.NewToolRunner()`
- Java: `client.beta().messages().toolRunner()`
- PHP: `$client->beta->messages->toolRunner()`
- TypeScript: `client.beta.messages.toolRunner()`

Python's own spelling is `client.beta.messages.tool_runner()`.